**Q: If my slash command asks for a particular subagent model and that model is restricted, will Claude Code tell me, or does it just quietly use something else?**

It tells you, as of version 2.1.223. That Claude Code release, dated August 6, 2026, added a warning for exactly this situation: the requested subagent model is restricted, so the parent model runs in its place. The warning was added for four kinds of requester: workflow agents, forked skills, slash commands and resumed background agents. When you see it, read it as notice that the work is being handled by the parent model and not by the model that your command, skill or agent asked for.